To block a prompt, a trivia app maker's service returns HTTP 403, and the developer is puzzled that some of those prompts still reach Claude.

With Inference hooks, available only to Claude Enterprise organizations, a 403 from the AI security server is a webhook failure. So are timeouts, unreachable endpoints, any other non-200 status including redirects, and unparseable or oversized bodies. A webhook failure never turns into a deny. The organization's failure handling setting takes over and determines whether the request or file is blocked or proceeds without inspection.

A real refusal is HTTP 200 with a JSON verdict:

```json
{
  "action": "deny",
  "deny_reason": "Remove the unreleased quiz answers and try again."
}
```

The body must be uncompressed, and Anthropic reads at most 64 KiB of it. An `action` other than `allow` or `deny` also counts as a failure.